**Q: I inherited an MCP Tunnels setup running on Docker Compose and I've been asked to swap out the tunnel token. What are the steps?**

Rotation in MCP Tunnels (private beta) starts in `docker-compose.yaml`. Find the `--token-version` argument of the `setup` service and increment it, for example from `--token-version=1` to `--token-version=2`. Then generate a fresh API token, paste it at the hidden prompt, re-run setup, and bring up cloudflared (Cloudflare's tunnel agent) with the new tunnel token:

```shell
read -rs API_TOKEN && export API_TOKEN
docker compose run --rm setup

export TUNNEL_TOKEN=$(sudo cat tunnel-data/tunnel-token)
docker compose up -d cloudflared
```

Two different tokens are involved here: the API token is given to setup, while the tunnel token is given to cloudflared. Once rotation completes, revoke the API token.